To pull the most impactful moments out of a sermon and present them as titled, categorized video clips, one church-focused product has Claude work from the sermon transcript. The analysis of the text determines which moments become clips. Anthropic's customer case study lists this capability under the name video clip selection, a feature of Pulpit AI, whose platform integrated Claude Sonnet.